A chess-coaching site is running an A/B test of its move commentary. One arm uses Claude Opus 5.6, and the control arm stays on a model released before Claude 4.6. After the developer added a US-only processing field to the experiment's shared settings, every control request started failing.

That field is `inference_geo`, the Messages API parameter that chooses where model inference runs. Only Claude 4.6 and later models accept it, and an earlier model answers with a 400 error when it is present. The fix is to send it on the newer arm alone, as in this Python SDK call:

```python
client = anthropic.Anthropic()

response = client.messages.create(
    model="claude-opus-5-6",
    max_tokens=1024,
    inference_geo="us",
    messages=[{"role": "user", "content": "Explain why Nf3 is strong here."}],
)
```

The control arm should omit the parameter. Its requests are billed at standard pricing, while the Opus 5.6 arm pays 1.1x for US-only inference.